**Q: Can Claude log my morning run into Apple Health? And can my cousin in Canada use it too?**

No on both counts. Claude's health features in the iOS app are read-only: Claude can read Apple Health data but cannot write or modify entries, so it can't record your run there. The features are in beta, require a Pro, Max or Ultra plan, and are currently limited to users in the US, which leaves out your cousin.

For an eligible user who grants permission, Claude reads and analyzes health and fitness data to show fitness patterns, track progress toward goals and visualize trends with native charts. Once your runs are in Apple Health, you could ask "Compare my workout consistency this month versus last month." Claude is not a medical device and cannot provide medical guidance, so always consult a licensed professional.